**Guaranteeing that the cheap model does the reading**

Henrik, a data journalist, wants certainty that every reading task goes to his inexpensive search agent, because his cost estimate depends on it.

In Claude Managed Agents (beta `managed-agents-2026-04-01`), the `multiagent_20261001` type turns on inline agents (agents the orchestrator defines itself) and workflow runs (orchestrator-written programs that the server executes) by default. With either left on, the orchestrator could hand work to agents other than the listed worker, and the split between the expensive and the cheap model is no longer guaranteed. Henrik disables both when he creates the orchestrator in Python:

```python
multiagent={
    "type": "multiagent_20261001",
    "subagents": {
        "type": "enabled",
        "inline_agents": {"type": "disabled"},
        "predefined_agents": [{"type": "agent", "id": worker.id}],
    },
    "workflows": {"type": "disabled"},
}
```

Disabling only one is not enough. With both off, each delegated task stays on `worker`, his search agent.